The unprefixed identifier `claude-opus-4-8` selects Claude Opus 4.8, a legacy Opus model, on five of the seven platforms that offer it. Those five are the Claude API, Claude Platform on AWS, Microsoft Foundry, Claude Models on Google Cloud (Google managed) and Claude Models on Google Cloud (Anthropic managed). The other two platforms, Amazon Bedrock and Amazon Bedrock (bedrock-runtime), each use their own prefixed ID.